Adding a missing person to a Salesforce deal happens in a fixed order. First comes a `Contact` record, unless the person already exists as an unconverted `Lead`, in which case that is reported. Only afterwards is an `OpportunityContactRole` proposed, and the user is told about the `Contact` and the role ahead of any write. Who is already on the deal is read from the `OpportunityContactRoles` subquery. This procedure comes from the deal cleanup checklist of Anthropic's `crm-autopilot` skill, in the small-business plugin.